Months ago, Priya added `CLAUDE_CODE_AUTO_MODE_SERVER=0` to her team's shared shell profile, and she wonders whether the line will keep working. In Claude Code's auto mode, a classifier checks actions such as shell commands and network requests before they run. Either the server does that checking or Claude Code sends its own classifier requests.

From February 16, 2027, at 18:00 UTC, Claude Code v2.1.345 or later stops sending its own classifier requests when the variable is `0`, on any provider. Outside cloud sessions, it also ignores the `0` from that date and asks the server to check each action that needs a check.

If Priya's teammates want to avoid those checks for most actions, they should use Manual or Accept edits mode. `Shift+Tab` switches permission modes. The variable itself is a temporary setting and may be removed in a later release.